**Keeping a Claude agent running until it stops requesting tools (Python)**

To let `claude-opus-5-6` carry on through a task on the Claude API, your code repeats three steps: execute what was requested, hand back the results, and send a new request. The signal to continue is the response field `stop_reason`, which reads `"tool_use"` while a tool result is awaited. Once it holds anything else, the repetition stops. This structure is the agentic loop. Below, `client` is the Anthropic Python SDK client, `tools` and `messages` are your definitions and history, and `run_tool` executes one tool.

```python
while response.stop_reason == "tool_use":
    tool_results = []
    for block in response.content:
        if block.type == "tool_use":
            result = run_tool(block.name, block.input)
            tool_results.append(
                {
                    "type": "tool_result",
                    "tool_use_id": block.id,
                    "content": json.dumps(result),
                }
            )
    messages.append({"role": "assistant", "content": response.content})
    messages.append({"role": "user", "content": tool_results})
    response = client.messages.create(
        model="claude-opus-5-6",
        max_tokens=1024,
        tools=tools,
        messages=messages,
    )
```